A student new to Claude Code has found the install line for a browser chat test tool and pastes it straight into her terminal shell, where it doesn't work. The line she copied for the fakechat plugin is a Claude Code command, so it belongs inside a Claude Code session and not at the shell prompt.

She first starts a session:

```sh
claude
```

Then, inside that session, she installs the plugin:

```
/plugin install fakechat@claude-plugins-official
```

The part after the `@` names the marketplace that fakechat comes from, `claude-plugins-official`. Installing is only the first step of setup. The fakechat server won't connect until she exits the session and starts a new one with `claude --channels plugin:fakechat@claude-plugins-official`.